Message threads support spans thirteen Opus, Sonnet and Haiku models. The feature is a Claude Messages API beta that lets later turns send only new messages.

- Opus: `claude-opus-5-6`, `claude-opus-5-5`, `claude-opus-5`, `claude-opus-4-8`, `claude-opus-4-7`, `claude-opus-4-6` and `claude-opus-4-5-20251101`
- Sonnet: `claude-sonnet-5-6`, `claude-sonnet-5-5`, `claude-sonnet-5` and `claude-sonnet-4-6`
- Haiku: `claude-haiku-5-5` and `claude-haiku-4-5-20251001`

Several Fable and Mythos models are supported too. Requests need the `message-threads-2026-08-12` beta header.